**Code review question: does this Python call give me a Sonnet 5 backend agent that consults Opus, and nothing more?**

```python
agent = client.beta.agents.create(
    name="Backend engineer",
    model="claude-sonnet-5",
    system="You implement backend features end to end. Consult the advisor before major backend design decisions.",
    multiagent={
        "type": "multiagent_20261001",
        "advisor": {"type": "enabled", "model": "claude-opus-5-6"},
    },
)
```

It does create a Claude Managed Agents (beta) agent on `claude-sonnet-5` with `claude-opus-5-6` as its advisor, the model it consults mid-turn for guidance. It grants more than that, though. `subagents` and `workflows` are left out, so both keep their enabled default, and the agent can delegate to inline agents (agents it defines itself) and start workflow runs. For an agent that only takes advice, add `"subagents": {"type": "disabled"}` and `"workflows": {"type": "disabled"}` to `multiagent`. Amazon Bedrock supports neither this type nor advisors.